PDF brand guides and PowerPoint brand decks in a Microsoft 365 organization are sought in SharePoint document libraries, using terms like "brand book", "brand guide" or "editorial guidelines". The sites to check before any others are the marketing and communications ones, said to be where brand docs most commonly sit, and content tagged as brand-related can be located through SharePoint metadata. That guidance is the Microsoft 365 strategy given to the discover-brand skill of Brand Voice, Tribe AI's plugin for Claude Cowork.